**Q: We keep account history in our CRM and chat about customers constantly. I figured Anthropic's customer-research skill lumps all of that together as internal stuff. Does it?**

It keeps them apart. The customer-research skill in the customer-support plugin ranks sources in five tiers, and these two land in different ones. Tier 2, organizational context, covers CRM notes (account notes, activity history, previous answers, opportunity details), the support platform if connected (previous resolutions, known issues, workarounds) and meeting notes recording previous discussions, decisions and commitments. Tier 3, team communications, covers chat channels, where Claude checks whether teammates have discussed or answered the topic before, along with previous email correspondence and calendar notes such as meeting agendas and post-meeting notes.